**Q: My rule of thumb for MCP: browsable context is a resource, and a one-click workflow is a prompt. Does that hold, and what am I leaving out?**

Both halves hold. They match the decision table in the `resources-and-prompts.md` reference of the `build-mcp-server` skill (`mcp-server-dev` plugin, anthropics/claude-plugins-official), which maps five goals to Model Context Protocol (MCP) features:

| Goal | Use |
|---|---|
| Let Claude fetch something on demand, with parameters | Tool |
| Expose browsable context (files, docs, schemas) | Resource |
| Expose a dynamic family of things (`db://{table}`) | Resource template |
| Give users a one-click workflow | Prompt |
| Ask the user something mid-tool | Elicitation |

Your rule omits tools, resource templates (one registration serving many URIs) and elicitation, which the skill covers in a separate file, `elicitation.md`.